For a scheduled task's cloud run, or a chat on the web or in the mobile apps, Claude can't be given use of a member's computer when Claude Enterprise has customer-managed encryption keys (CMEK). The locked setting is Computer access, and it has no say over Claude Desktop chats on that computer. Use of the member's browser is a separate feature that the organization's key does encrypt: Claude in Chrome, configured at `claude.ai/admin-settings/browser-extension`, its own item under **Organization settings** in claude.ai.